**Q: I'm new to the TypeScript Agent SDK. What's the minimum shape of a user message object, and what else can go on it?**

In `@anthropic-ai/claude-agent-sdk`, user input is typed `SDKUserMessage`, and three fields are required: `type: "user"`, `message` (a `MessageParam` from the Anthropic SDK), and `parent_tool_use_id`, which is a `string` or `null`. You can't leave that last one out, even when it's `null`.

```typescript
const message: SDKUserMessage = {
  type: "user",
  message: { role: "user", content: "Hello" },
  parent_tool_use_id: null,
};
```

Everything else is optional: `uuid`, `session_id`, `agent_id`, `pasted_content`, `isSynthetic`, `shouldQuery`, `client_composed`, `tool_use_result`, `priority`, `origin` and `inline_pastes`. Several of the optional fields need a minimum SDK version; `pasted_content`, for example, requires Agent SDK v0.3.277 or later.